**Q: I assumed "easy" was a safe, friendly word for onboarding copy. Doesn't the brand-review skill in Anthropic's marketing plugin encourage it?**

A: No, it recommends against it. The brand-review skill in the marketing plugin of Anthropic's knowledge-work-plugins repository advises writing "simple" or "straightforward" instead of "easy". Its stated reason is that what is easy varies by person. The advice is one item in the skill's inclusive language guidance, under terminology management. Following it, a line such as "Setup is easy" would become "Setup is simple" or "Setup is straightforward", which avoids telling readers that a task is easy when it may not be easy for them.